Signing with AWS credentials and sending through Amazon's gateway is how organization-management calls are made on one Claude deployment option, where neither an `sk-ant-admin...` key nor an `org:admin` OAuth token is accepted. What such calls can do is limited: manage workspaces, handle customer-managed encryption keys (CMEK) through the external-key endpoints, manage telemetry destinations, and read the beta usage and cost analytics. That subset is the Admin API as offered on Claude Platform on AWS.